A backend engineer maintains the authentication service for a language-tutoring platform. Product managers want students to log in with their Claude account, and she needs to know whether this means a custom handshake or a standard protocol before she estimates the work.

Sign in with Claude, currently in beta, is built on Claude Platform OAuth and follows a standard. Each sign-in is an OpenID Connect (OIDC) authorization code flow: her app sends the student to Claude, gets a code back, and exchanges that code for an ID token. The flow uses Proof Key for Code Exchange (PKCE).

Anthropic is the OpenID provider in this arrangement. She should therefore plan the work as an OIDC authorization code flow with PKCE, with Anthropic on the provider side.